**The memory tool's `view` command**

The `view` command of Claude's memory tool (`memory_20250818`) accepts either a directory or a file. In the Claude Cookbook tutorial "Memory & context management with Claude Sonnet 4.6" (May 22, 2025), `view /memories` returned a listing of the directory's entries. Pointed at `/memories/review.md`, the same command returned the file's contents with line numbers. The results below come from that tutorial's run, with the file output shortened.

```
view /memories
Directory: /memories
- review.md

view /memories/review.md
   1: # Code Review: Multi-threaded Web Scraper
   2: 
   3: ## Issue
```